**Microsoft rejects my login when I connect Microsoft 365 to Claude. The password is definitely right. What gives?**

Check which account option you picked. Claude's Microsoft 365 connector, which links SharePoint, OneDrive, Outlook, and Teams to Claude, can ask whether you're connecting a **Personal account** or a **Work or school account**. Each option accepts only that kind of account, so a correct password still fails under the wrong choice. An Outlook.com, Hotmail, Live, or MSN address belongs under **Personal account**, and an account from your employer or school belongs under **Work or school account**. Try again with the matching option. Personal accounts work on Free, Pro, Max, and Ultra plans only, because Team and Enterprise plans support just work or school accounts.